Whether a prompt expansion involves a slash command or an MCP (Model Context Protocol) prompt is visible to TypeScript Agent SDK hooks through `expansion_type`, set to `"slash_command"` or `"mcp_prompt"`. Alongside it come the command's name in `command_name`, its arguments as a single string in `command_args`, the `prompt` string and, optionally, `command_source`. These fields make up `UserPromptExpansionHookInput`, delivered for the `UserPromptExpansion` event.

```typescript
function logExpansion(input: HookInput) {
  if (input.hook_event_name !== "UserPromptExpansion") return;
  if (input.expansion_type === "mcp_prompt") {
    console.log(input.command_name, input.command_args);
  }
}
```